**Three gains from generating nothing during a cache warm-up**

Zero billed output tokens, no one-token answer to throw away, and a request whose purpose is unambiguous: a Claude Messages API warm-up call gets all three when it asks for no output. The response then has an empty `content` array, although a cache write is still charged if the prefix was not already cached. The setting responsible is `max_tokens: 0`, which is favored over sending `max_tokens: 1` as long as the request has no option, such as `stream: true`, that rules it out.